Before making an offer on a Harlem townhouse, a buyer wants to look into the building's paper trail: permits, violations, past transactions, and whether a brownfield site is in the picture. He would like to know if the records plugin he added to Claude has tools for those topics.

Akil — New York City, which brings the city's public records into Claude, lists several building and property tools. Their names all start with the prefix `akil_`:

```
akil_building_permits
akil_building_violations
akil_building_violation_record
akil_acris_transactions
akil_brownfield_sites
```

Permits, violations, transactions and brownfield sites each appear by name, and violations have two tools, `akil_building_violations` and `akil_building_violation_record`. Access is read-only. Akil's listing also cautions that an empty result doesn't prove that no records exist, so a search that shows no violations isn't enough for the buyer to conclude there are none.